**Getting Claude's final answer after tool calls finish**

Often an application only wants the reply Claude gives after every tool call is done. The Claude TypeScript SDK can deliver that through one `await`: describe the tools, send the prompt, and wait for the last message, then read the blocks of type `text`. In the code, `client` is an SDK client and the two tools were defined earlier with the `betaZodTool()` helper. The method that creates the awaited object is the beta `client.beta.messages.toolRunner`:

```typescript
const runner = client.beta.messages.toolRunner({
  model: "claude-sonnet-5",
  max_tokens: 1024,
  messages: [
    {
      role: "user",
      content:
        "I'm packing for a three-day trip to Denver. What's the weather today and over the next few days?",
    },
  ],
  tools: [weatherTool, forecastTool],
});
const finalMessage = await runner;
for (const block of finalMessage.content) {
  if (block.type === "text") console.log(block.text);
}
```